An office manager at an architecture firm gets the same question from three colleagues in one week: can they talk to Claude out loud, and do they need a more expensive subscription for it? One uses the firm's Team plan on a laptop, one has a Free account on an Android phone, and one pays for Max.

All three can use voice mode, the Claude feature for spoken conversations. It is available on every plan: Free, Pro, Max, Team, and Enterprise. It runs on Claude Mobile (iOS and Android), on Claude Desktop, and on the web.

The manager should pass along two qualifications. Voice mode is a beta feature. It is also built to work best from a phone, so the laptop user can talk to Claude in the desktop app or a browser but may prefer the mobile app.